**How to close off home directories in Anthropic Sandbox Runtime**

Anthropic Sandbox Runtime (srt) allows all reads by default and denies all writes by default. Reads use a deny-then-allow pattern and writes an allow-only one, so hiding files from a sandboxed process takes an explicit rule. These steps edit the `filesystem` object in `~/.srt-settings.json`.

1. **Deny the tree.** Put the path in `denyRead`: `/home` on Linux or `/Users` on macOS. An empty `denyRead` array would leave full read access in place.

2. **Re-open the working directory.** Add `"."` to `allowRead`, which re-allows reading inside a denied region and takes precedence over `denyRead`.

3. **Restore the convenience directories if they are wanted.** Without any listing, srt makes four things writable: the child's stdio, `/tmp/claude`, `~/.npm/_logs` and `~/.claude/debug`. A `denyRead` entry that covers the last two drops them, and they are kept only when an `allowRead` entry beneath that deny re-opens them. Listing them in `allowWrite` keeps them writable under a home read-deny.

On Linux, the resulting object looks like this:

```json
"filesystem": {
  "denyRead": ["/home"],
  "allowRead": ["."],
  "allowWrite": [".", "~/.npm/_logs", "~/.claude/debug"],
  "denyWrite": []
}
```

4. **Know what the broadest deny does.** On Linux, `denyRead: ["/"]` denies every directory in `/` with three exceptions: `/proc`, `/dev` and `/sys`. Symlinks at that level receive no separate mount. On a usr-merged system, `/bin` and `/lib` are such links, and what they lead to is denied together with the directory that contains it.